**`pagination.PageCursor` and `pagination.Page` in organization lists (Anthropic Go SDK)**

`pagination.PageCursor` and `pagination.Page` are two generic types that `List` methods under `client.Organization` return in the Anthropic Go SDK. `pagination.PageCursor` is the result for federation rules, federation rule workspaces, service accounts and service account workspaces. `pagination.Page` is the result for invites and users.

```go
// Federation.Rules.List            *pagination.PageCursor[anthropic.FederationRule]
// Federation.Rules.Workspaces.List *pagination.PageCursor[anthropic.FederationRuleWorkspace]
// ServiceAccounts.List             *pagination.PageCursor[anthropic.ServiceAccount]
// ServiceAccounts.Workspaces.List  *pagination.PageCursor[anthropic.ServiceAccountWorkspaceMember]
// Invites.List                     *pagination.Page[anthropic.OrganizationInvite]
// Users.List                       *pagination.Page[anthropic.OrganizationUser]
```